When a Model Context Protocol (MCP) server fails to connect, checking the client's logs comes first, so it helps to know where Claude Desktop keeps them. A Windows user looks in `%APPDATA%\Claude\logs`. On Linux, the folder is `~/.config/Claude/logs`. Mac users find theirs at `~/Library/Logs/Claude`. Each of the three platforms that Claude Desktop supports has its own log location.